**Failing the build when a plugin's skill gets worse**

Oleg maintains an internal Claude Code plugin that ships a skill, a `SKILL.md` file of instructions for triaging bug reports. Teammates edit it often, and he learns about regressions only when someone complains. He wants the pipeline to catch them.

`claude plugin eval` is built for a skill that ships in a plugin. It runs each prompt in an isolated session, once with the plugin and once without, which gives a baseline to compare against. It scores the results with graders, either ones Oleg defines or ones it writes for him.

The exit code is what makes it usable in continuous integration (CI). The command exits non-zero when the score falls below a threshold, so Oleg can gate his pipeline on it.

Its eval format isn't interchangeable with the `evals/evals.json` format of the skill-creator plugin.